**Q: I've always assumed the safest way to use Claude Code is to start loose and feed in details a little at a time, like pair programming. Is that still best with Opus 4.7?**

No. Anthropic's April 16, 2026 advice for Claude Opus 4.7 in Claude Code is to treat the model like a capable engineer you are delegating to rather than a pair programmer you guide line by line. Specify the task in the first turn, including your intent, constraints, acceptance criteria and the relevant file locations. Anthropic says such well-specified descriptions give Opus 4.7 the context it needs for stronger outputs, while ambiguous prompts conveyed progressively across many turns tend to reduce token efficiency and sometimes overall quality.